Priya runs finance operations for a mid-sized distributor. Every month she copies numbers from CSV exports into a spreadsheet, rebuilds the same charts, pastes them into slides, and prints a summary for the board. She writes some Python and wants a worked example of having Claude produce those files directly.

The Claude Cookbook notebook "Claude Skills for financial applications," published October 15, 2025, fits her situation. It uses Claude's Excel, PowerPoint and PDF skills, reached through the Anthropic Python SDK, to build financial dashboards, portfolio analytics and automated reporting workflows. Those three skills match the three kinds of file she makes by hand: workbooks, slide decks and PDF documents. The notebook assumes that Notebook 1, Introduction to Skills, has been completed, so Priya finishes that setup first and then works through the dashboard, portfolio analysis and reporting pipeline use cases.